The `configs` array of `agent_toolset_20260401` is where Claude Managed Agents limits the web tools independently of the environment. Environments with `unrestricted` networking and self-hosted environments put no limit on what `web_search` and `web_fetch` reach, so the control that holds everywhere is `allowed_domains` or `blocked_domains` (one of them, never both) on the tool's entry:

```json
{
  "type": "web_fetch",
  "name": "web_fetch",
  "enabled": true,
  "allowed_domains": ["docs.example.com"]
}
```